**Key permissions and the edge of Managed Agents security settings**

Key permissions are outside what the security settings of Claude Managed Agents (beta) control. Limit a key's permissions at the service that issued it. Three other things are also left unsecured by these settings:

- your custom tools
- your MCP servers
- your self-hosted infrastructure

A deployment with strict settings still depends on how those components and keys are secured separately.